An online shop's back-office agent, built on Claude Managed Agents, looks up orders, edits listings and issues refunds through MCP tools. The developer maintains a growing hand-written list of which calls are harmless and which need the owner's sign-off, and it falls behind each time a tool is added.

On September 10, 2026, Claude Managed Agents permission policies, the rules deciding whether a tool call may run, gained the option `auto`. Under `auto`, the server evaluates each agent or MCP tool call and takes one of three actions: it runs the call, denies it, or pauses for your approval. The shop still needs someone to answer the paused calls.

To see what was decided, read the session's events. `agent.tool_use` and `agent.mcp_tool_use` events report how each call was evaluated in an `evaluation` field, alongside `evaluated_permission`.